Session transcripts in Anthropic's Compliance API leave out thinking blocks, token usage, cost, and latency. This holds for local sessions on users' machines as well as remote sessions in the cloud. Two of those items have another home: token usage and cost are available through the Claude Enterprise Analytics API. The transcripts themselves carry user prompts, assistant text responses, and tool calls with their results.